**How are skills listed in an archived Managed Agents session?**

*Looking at the archive response, how do I tell which skills were Anthropic's and which were custom?*

Check the `type` on each entry of `agent.skills`. In the example response of Archive Session (`POST /v1/sessions/{session_id}/archive`, Managed Agents beta in the Claude API), every skill entry has three fields: `skill_id`, `type` and `version`. The example shows one skill of each of two types:

```json
"skills": [
  { "skill_id": "xlsx", "type": "anthropic", "version": "1" },
  { "skill_id": "skill_011CZkZFNu9hAbo3jZPRgTmx", "type": "custom", "version": "2" }
]
```

The `anthropic` skill has the plain ID `xlsx`, while the `custom` skill's ID begins with `skill_`. Both versions are strings.